Pulling settings into a repository's `.git/config` through a conditional include can block worktree creation in Claude Code, while the same construct in the global git config causes no such failure. Write the included settings straight into `.git/config`, drop the `includeIf` entry, and run the creation again. The message for this case reads `The repository git config has a conditional include (includeIf)`.